`oauth.scope` is a string in a Claude Desktop on 3P `managedMcpServers` entry that lists, separated by spaces, the OAuth scopes to request when a person signs in to that MCP server. Left unset, the request uses the scopes that the server advertises. The setting becomes required in three cases: with Tenant ID (`oauth.tenantId`), with Auto-connect (`oauth.autoConnect`), or when no resource parameter is sent (`oauth.omitResource`).